**Decision guide: faceless-video, krea-generate or krea-marketing?**

Three of the skills in the Krea plugin for Claude, which is listed in the Claude marketplace, cover different kinds of request. The questions below follow what each skill's description says.

**Are you about to generate an image or video, make an edit, or run an enhancement?**
The krea-generate skill is described as the one to use before any such generation, with one exception: the simplest one-shot request. It supplies model recommendations and prompting guides, so it helps with choosing a model and writing the prompt before anything is produced.

**Is the work marketing or paid-social creative?**
That is the stated purpose of krea-marketing. Its description names packaging design and mockups, product photoshoots, marketplace cards, static ads, UGC (user-generated content) ads, video ads, campaign key visuals, ad storyboards, and product launches. A request for a packaging mockup or an ad storyboard matches this list directly.

**Do you want a complete, narrated story or explainer told over several scenes?**
The faceless-video skill creates finished, multi-scene, narrator-led faceless videos. Its range covers explainers, documentaries, educational stories, myth or fairy-tale retellings, kids stories, and narrated picture stories.

**Is it only one clip?**
Then faceless-video is ruled out, because its description says not to use it for a single clip.